**Q: New here. I listed Claude Tag channels without any paging options and the response held 20. Is that a cap, and what order are they in?**

Twenty is the default page size. The `limit` parameter (`Limit` in the C# and Go SDKs) changes it, and it accepts 1 through 100. Anything outside that range, such as 0 or 101, gets a `400`, and this applies to every list endpoint in the Claude Tag API.

Results come back sorted by `created_at`, with the most recently created item first. That order is fixed, so sort on your side if you need something else. To see the remaining channels, request further pages with the `next_page` cursor. The API is in beta and available only to Claude Enterprise organizations.